The media limit per request for Claude Opus 4.6 and Claude Sonnet 4.6 rose sixfold when the 1M-token context window became generally available. A single request could now carry up to 600 images or PDF pages, where the earlier limit was 100. On the day of Anthropic's announcement, the expanded limit was available on the Claude Platform natively, on Microsoft Foundry, and on Google Cloud's Vertex AI.